# Models and Messages in the Anthropic PHP SDK, October to November 2026

The Anthropic PHP SDK gained new models, richer model metadata and new Messages features over five weeks of releases in late 2026.

## New models

Version 0.56.0 (2026-10-07) added `claude-haiku-5-5`, and with it typed tool calls for the computer and browser toolsets. A month later, version 1.7.0 (2026-11-09) added two more models, `claude-fable-5-2` and `claude-mythos-5-2`.

## Describing a model

A model object is the record that the API returns for a model, and its capabilities report what that model supports. Three releases extended this information:

- 0.55.0 (2026-10-06) put `line` on model objects, added `disabled` to the thinking types in model capabilities, and added web search and code execution support to those capabilities.
- 0.56.0 (2026-10-07) added lifecycle stage fields and a filter to `/v1/models`.
- 0.59.0 (2026-10-15) added `between_tools` to the thinking types in model capabilities.

A PHP program that inspects capabilities for the `between_tools` thinking type therefore needs 0.59.0 or later, whereas `disabled` appears from 0.55.0.

## Messages

Version 0.59.0 also changed Messages on both sides of a call: it introduced the `speed` parameter, and it added the `usage.speed` field. Support for message threads followed in 1.2.0 (2026-10-23). That same 1.2.0 release changed reporting as well, adding usage and cost reports by dimension and marking the older reports as legacy. Of the features described here, message threads, the reports by dimension and the two models from 1.7.0 are the ones that require a 1.x version of the PHP SDK.